The financial-statements skill in Anthropic's finance plugin lists revenue disaggregation among its common presentation considerations for the income statement. It notes that ASC 606 requires revenue to be disaggregated, or broken out, into categories. Those categories must depict how the nature, amount, timing and uncertainty of revenue are affected by economic factors. The skill is published in the anthropics/knowledge-work-plugins repository on GitHub.